**A PDF and a blank workbook**

Mei teaches high school economics and is considering a career change. She has a consulting case open in one window and an empty spreadsheet in another, and she can't tell what to build or what she is supposed to figure out.

Claude addresses both gaps. From an uploaded consulting case, it builds a complete practice environment with two parts. The first is a spreadsheet model that holds data extracted from the case along with analytical frameworks, the structures used to work through a business problem. The second is structured guidance on what to analyze and how to approach the recommendation.

Mei uploads the PDF, tells Claude her goal, and asks for a spreadsheet model with formulas and frameworks plus the questions to focus on. She then works through the analysis in the model and writes her own recommendation.